Mock interviews in a job-coaching app run long, so the backend keeps only the newest twenty messages and loses the candidate's early answers. The app calls Claude Sonnet 4.6, and the team's new deployment will be Microsoft Foundry (hosted on Azure).

A better tool than truncation is on-demand compaction, a Messages API beta: the app asks Claude for a summary at a moment it chooses and continues from that summary. The request adds the `compact-2026-09-04` beta header and this parameter:

```json
"compaction": {"type": "summarize"}
```

The model choice needs attention. On the Azure-hosted offering, the Sonnet models that can use the beta are Claude Sonnet 5.6, Claude Sonnet 5.5 and Claude Sonnet 5. Of the two Foundry offerings, only Microsoft Foundry (hosted on Anthropic) lists Claude Sonnet 4.6. The team can move to one of those three Sonnet models or deploy on the Anthropic-hosted offering.